**Overall active users count**

The overall active users count is the figure to use for the number of people using Claude in a Team organization. Reports can list Chat, Cowork, and Chat and Cowork unified (the line for the new unified Claude experience, which merges chat and Cowork) separately, but their user numbers should not be added together. One person can be active in more than one product, so a sum can count that person more than once.